**How do I read an account's indicators settings in Zoom Revenue Accelerator?**

Send a GET request to `/zra/settings/indicators`. In the Zoom Revenue Accelerator API this operation belongs to the Accounts tag, has the summary "Get indicators settings" and carries the operation ID `accountIndicatorsSettings`. With the base URL attached, the call is:

```
GET https://api.zoom.us/v2/zra/settings/indicators
```

An older version exists at GET `/iq/settings/indicators`, with the operation ID `accountSettingsIndicatorsDeprecated`, and it is marked deprecated. These two are the only operations under Accounts in the Zoom plugin's endpoint inventory, which makes the `/zra/` path the single non-deprecated one in that tag. Scopes are defined per operation, so check the Zoom API Hub page for the exact scopes before you implement it.